Ravi is designing a database table at a software startup to store who signed off on each Claude security control, when, and why. His draft requires a person in every row and labels the note as that person's own words.

The Compliance API's security posture response (`GET /v1/compliance/organizations/{organization_id}/security_posture`) calls a sign-off an `attestation`. `attested_at` is a date-time. `comment` holds at most 2,000 characters and is the text of the last save, which can keep words that an earlier administrator wrote. It is null if there is none or if `comments_status` is not `available`.

`attested_by` has `type` `user_actor` and a `user_id` prefixed `user_`. Ravi's person column must allow null. The field is null when `comments_status` is `not_permitted`, when showing who attested is not enabled for the organization, when the person's account has been deleted, or while Anthropic holds back who attested for every organization.